An interactive session opening when an import was expected was the behavior of Claude Code versions earlier than v2.1.222 with the import flow turned off. On those versions, the word after `claude` was read as a prompt, so no "not yet available in this build" message appeared to explain that the flow was off. The command affected was `claude import`.